**I'm writing egress rules. What does the self-hosted Agent Proxy connect to for its Google Cloud identity?**

There are two groups of destinations. Claude Code's self-hosted Agent Proxy talks to the metadata server over plain HTTP. Over HTTPS, it connects to `secretmanager.googleapis.com` and to whichever token hosts its credential file names. Examples of those token hosts are:

- `oauth2.googleapis.com`
- `sts.googleapis.com`
- `iamcredentials.googleapis.com`

That list is illustrative, so check your own credential file for the hosts it names. These calls work through Private Google Access. All of this applies only when the proxy has a Google Cloud identity, which it needs if its secrets file reads Google Cloud Secret Manager or adds Google Cloud tokens to sessions' requests.